A finance manager spots green and purple text in a buyout model whose backgrounds are all blue, grey or white, and wonders whether two formatting rules are clashing. In the lbo-model skill from Anthropic's anthropics/financial-services repository, they are separate systems that work together. For cell fills in an LBO (Leveraged Buyout) model, the skill keeps Claude to three blues, one grey and white, with no greens, yellows, reds or multiple accents. It says a professional LBO model uses restraint. If the template has its own colors, Claude follows those instead.

Font colors do a different job: blue, black, purple and green distinguish inputs, formulas and links. For input cells, the blue font is the signal and the fill, light grey `#F2F2F2` or white, is secondary.